Name, description, function: these three arguments, in that order, define an email tool with an approval check for the beta tool runner in the Claude API's Go SDK. The name is `"send_email"`, the description is `"Send an email"`, and the function has this signature:

```go
func(ctx context.Context, input SendEmailInput) (anthropic.BetaToolResultBlockParamContentUnion, error)
```

The recipient reaches the function through a struct whose tags mark the field as required:

```go
type SendEmailInput struct {
    To string `json:"to" jsonschema:"required"`
}
```

The constructor that accepts all three arguments is `toolrunner.NewBetaToolFromJSONSchema`.